A new contributor browses the GitHub organization of the Model Context Protocol (MCP), looking for the optional authentication-related additions to the protocol. She cannot tell which of the repositories would hold them.

She should look for an extension repository. SEP-2133, created on 2025-01-21, defines this as a repository within the official modelcontextprotocol GitHub organization whose name has the `ext-` prefix, such as `ext-auth` or `ext-apps`. Each one groups official MCP extensions in a specific area, for example auth, transport or financial services. For her search, the place to start is https://github.com/modelcontextprotocol/ext-auth.

If the area she cares about has no such repository, the decision to add one is not hers: extension repositories are created at the discretion of the core maintainers. SEP-2133 preserves the design as accepted, and later changes appear in the current MCP specification and its changelog.